Rising Academies is an education organization that works with communities across Sub-Saharan Africa. It used Claude, through the Claude Platform, to develop two mobile-based educational tools. The first is Rori, a virtual math tutor for students. The second is Tari, a support system for teachers, which Anthropic's customer case study described as newly launched. Both tools complement existing educational systems rather than replacing them, and they deliver additional learning resources through widely used mobile platforms.